Meeting prep, deal reviews, stakeholder mapping and relationship intelligence are the uses that one kind of account and contact research in Claude is built for. It joins a user's own CRM (customer relationship management) and conversation history to outside market data. That market data is ZoomInfo's, and the deep research is run through the ZoomInfo connector listed in the Claude marketplace.